The brief-section-drafter skill in Anthropic's claude-for-legal repository (litigation-legal plugin) scripts what Claude should say when legal research turns up little for an authority the draft needs. The message opens with "The search returned [N] results from [tool]. Coverage appears thin for [issue / holding]." It then lists four options: broaden the search query, try a different research tool, search the web, or leave the `[CITE NEEDED]` marker and stop. Web results are tagged `[web search — verify]` and should be checked against a primary source before anyone relies on them.